# Comparing Three Ways to Measure a Table

The `/explore-data` skill in Anthropic's Data Analyst plugin (knowledge-work-plugins repository) offers SQL patterns for use with a connected data warehouse. Three of them answer different questions about a table: what it contains, how large it is, and how many rows it holds.

| Question | Written for | Coverage of one run |
|---|---|---|
| Column details | PostgreSQL | The named table |
| Table sizes | PostgreSQL | A ranked list of tables |
| Row count | General pattern | One table |

**Structure.** Column names, data types, nullability and defaults come from this query, in which `'my_table'` stands in for the actual table name:

```sql
SELECT column_name, data_type, is_nullable, column_default
FROM information_schema.columns
WHERE table_name = 'my_table'
ORDER BY ordinal_position;
```

**Size.** No table name is needed for the size query. The `DESC` ordering places the biggest table at the top and the smallest at the bottom:

```sql
SELECT relname, pg_size_pretty(pg_total_relation_size(relid))
FROM pg_catalog.pg_statio_user_tables
ORDER BY pg_total_relation_size(relid) DESC;
```

**Rows.** Counting rows across all tables means repeating one short statement per table:

```sql
SELECT COUNT(*) FROM table_name
```

Scale affects how precise a profile is. According to the skill, once a table is very large (100M+ rows), its profiling queries fall back on sampling by default, which means that they examine a portion of the data. A user who wants exact counts in that situation is expected to say so.